How much Claude data a compliance integration can pull depends on whether the customer is on Claude Enterprise. Activity events are open to both Claude Console and Claude Enterprise customers. User, role, and group listings, each organization's effective settings, claude.ai chats, files, and projects, and sessions in Claude apps are covered for Claude Enterprise organizations. The shared piece is called the Activity Feed, and the interface that offers all of this is the Compliance API.